**Decision guide: which exception to raise in anthropic-sdk-python**

The error hierarchy of Anthropic's Python SDK is defined in `_exceptions.py`. `AnthropicError` is its root. `APIStatusError` has one subclass per status and takes `.type` from the response body. `APIConnectionError` and `APITimeoutError` cover transport failures, and raising `RetryableError` opts a request into the retry policy. For a new failure, the rules in the repository's CLAUDE.md can be applied as these questions.

**Is it raised while a request is in flight?** Code in credential providers, auth flows, middleware and transports raises something derived from `AnthropicError`. The send loop wraps any other exception as `APIConnectionError`, and that gets retried.

**Does it come from logic specific to this SDK or the API?** Then it is an `AnthropicError` subclass. The guide's examples are a failed token exchange, a missing extra, and credentials, a region or a project that can't be resolved from the arguments, the environment and cloud config.

**Would any Python library raise it the same way?** Then it is the builtin. `TypeError` is for an argument of the wrong type. `ValueError` is for a value out of range, or for arguments that can't be combined.

**Is it one of a family of errors?** The family gets its own subclass, as `WorkloadIdentityError` does.

**Is it raised from more than one place?** It gets a named subclass, one per failure, and in tools that subclass derives from `ToolError`. The guide rules out pairing a message-format constant with a `make_error()` helper for this purpose.

**Is the message used only once?** It can stay inline at the place where it is raised.